Roots in the Model Context Protocol (MCP), which are the local files and folders granted to an MCP server, let users refer to a file by its name alone. A request as short as "convert biking.mp4" is enough, and Claude finds the full path automatically by looking through the granted directories. The alternative is to require users to supply a complete file path with every request, an approach that solves the lookup problem but is not user-friendly.